# Choosing a sign-in option for an MCP server used with Claude

An MCP server hosted at a public URL needs its own decision about who may use it. Your users may already sign in to the Claude app, but that login doesn't guard the server. Anyone who finds the URL can write a script that calls the server's tools directly, with Claude nowhere involved. Sign-in on the server itself, formally called authentication, is what keeps those outsiders out.

Claude supports three options: no sign-in, an API key, and OAuth, a standard that lets each person sign in with their own account. Two questions lead to the right one.

**Question 1: Is every tool safe for anyone on the internet?** A safe tool reads only public data, changes nothing, and costs you little to run. A server without sign-in runs its tools for whoever has the URL, so all of its tools have to pass this test. If they do, skip sign-in, as a public website would.

**Question 2: If not, does any tool need to know who the user is?** The answer is yes when a tool records who did something, shows a person their own data, or is limited to some members of an organization. In that case choose OAuth. Otherwise choose an API key, which blocks outsiders and takes less setup.

| Server | Safe for anyone? | Needs the user's identity? | Option |
|---|---|---|---|
| Searches public help pages | Yes | No | No sign-in |
| Searches the staff handbook | No | No | API key |
| Books meeting rooms for staff | No | Yes | OAuth |